Priya, a front-end developer, works with Claude Code inside VS Code. Halfway through a refactor she forgets which config file Claude read earlier. She doesn't want a small aside like that added to the main conversation history, and she expects to have a second question right after the first.

The `/btw` command fits. It asks a side question about the current work without adding to the conversation history. In the chat panel of the Claude Code VS Code extension she types:

```
/btw what was the name of that config file again?
```

A side question panel opens, instead of the dismissible overlay that `/btw` shows in the terminal. She asks her follow-up questions in that panel. This behavior needs the VS Code extension at v2.1.227 or later. Side questions have no tool access, so Claude answers only from what is already in context.